Themes are not the only thing a reader may want from a weekly scan; whose posts got people talking is also useful. Field monitor, a Claude Managed Agents quickstart, asks its agent to report that in a list of its own, apart from the theme clusters. People are chosen by how much discussion their posts drove in the window, using HN points, citations and RT velocity as measures. The prompt labels the result the "who to follow" delta.